An application that submits Claude requests in bulk and reads the answers weeks later has a deadline: retrieval must happen within 29 days of creating the batch. Anything needed beyond that point should be downloaded and stored by the application in time. This availability period applies to the Message Batches API, which processes Messages API requests asynchronously.